"Get plan usage" and "List upcoming renewal accounts" are two Zoom APIs that each appear under more than one classic OAuth scope. In the Zoom plugin's classic scopes reference, kept in Anthropic's knowledge-work-plugins repository, both are listed for `account:master` ("View and manage sub accounts") in the Account category and again for `billing:master` ("View and manage sub account's billing info") in the Billing category.